**Q: When Claude builds a Word document with the S&P Global tear-sheet skill, does it write its own styling code?**

No. The tear-sheet skill, part of the partner-built S&P Global plugin in the anthropics/financial-services GitHub repository, supplies ready-made docx-js component functions and constants, and Claude is told to copy all of them into the Node.js script it generates. The banner comes from `createHeaderBanner(...)` rather than hand-built paragraphs and tables. Every section title goes through `createSectionHeader(...)`, and paragraph borders are never set manually. The result of `createFooter(date)` is passed to the Document constructor's `footers.default` property.

```javascript
// leftFields / rightFields: arrays of { label: string, value: string }
createHeaderBanner(companyName, leftFields, rightFields); // returns [banner, kvTable]
createSectionHeader(text);         // one Paragraph with a bottom border
createFooter("February 23, 2026"); // goes to footers.default
```